**Q: Since two embedded scaffolds are allowed per task, I figure Anthropic's `k12-lesson-differentiation` skill just defaults to using two. Is that so?**

A: No, a second one has to earn its place. The skill's social studies reference caps embedded scaffolds, the supports printed directly on a task, at 1–2 per task, and it tells Claude to pick a primary scaffold first. A second is added only if it contributes a genuinely different mode. If the second scaffold asks the student to do the same cognitive work as the first, the instruction is to drop it and leave the task with its primary scaffold.